**I assumed Inference hooks would show my server Claude's answer after it's generated, maybe several times per reply. Is that how the prompt event works?**

No on both counts. The prompt frame, the request body whose top-level `type` is `"prompt"`, goes out before inference starts, and it goes out once for each governed inference request. At that point the model hasn't begun producing its response to that request.

Anthropic then holds the request. It waits until your AI security server (the HTTPS service your Claude Enterprise organization configures as the endpoint) responds, or until the verdict timeout elapses, whichever comes first. Time your server spends deciding is time the request spends waiting, so aim to answer inside the timeout.